**`supplier-bid.md` contract**

`shared/contracts/supplier-bid.md` is the shared contract in the Claude for Manufacturing plugin into which the supplier-quote-request skill reads each returned bid. It mirrors, field for field, the bid structure that the quote request mandates. Any field that the supplier did not supply is listed in `fields_missing`, and the restatement request, which sends the bid back to be redone, names that field. The skill's bid-comparability reference then directs the reader to `bid-comparison.md`.